An interview-practice app holds long conversations through the Claude API with prompt caching, which reuses the already processed beginning of a prompt. It also uses structured outputs, the feature that enforces a schema on Claude's response. During questioning it sends a "question" format, and every few turns it switches to a "feedback" format. The turns right after each switch are slow to start.

Changing the structured outputs format in the middle of a conversation invalidates the prompt cache. The history is then read as uncached input, and every uncached input token adds to the time to first token.

The developer designs one format that serves the whole conversation, with room for both a question and feedback, and sends it unchanged on every turn. A stable schema has a second benefit: it avoids the one-time compile wait that a new or changed schema pays.